During code review at a wedding-planning app, a reviewer notices that the script for capping the demo workspace builds its URL from an identifier starting with `rlg_`, copied from inside a nested object.

That is the wrong identifier for the Set Workspace Rate Limits endpoint of Claude Platform's Rate Limits API:

```
POST /v1/organizations/workspaces/{workspace_id}/rate_limits/{rate_limit_id}
```

Each entry from the organization list endpoint describes one rate limit group and has two `id` fields. The top-level `id` of the entry is what belongs in `rate_limit_id`. The `rlg_` value sits in the entry's `group` object and shouldn't be passed. The workspace list endpoint offers the usable value under the name `rate_limit_id`, for example `rlt_01NwFawrTvAijwqn8AjKVBPS`.

These IDs differ among organizations, so the script should look them up in each organization that it manages. The endpoint requires Admin API credentials and is not available on Claude Platform on AWS.